A game modder named Rafael saved an API key in his Windows settings last year. He has since bought a Claude subscription and logged into Claude Code with it, but pay-as-you-go charges keep arriving on the old API account.

The cause is the permanent `ANTHROPIC_API_KEY` variable. Claude Code prioritizes a key in the environment over an authenticated subscription and bills the account tied to that key. To remove it for good on Windows, Rafael deletes the variable from the System Environment Variables settings. The Environment Variables window is reached through System Properties → Advanced → Environment Variables, the same place where a permanent key is created. After deleting it, he restarts his terminal, a step that people often miss after changing environment variables. Running `/status` in Claude Code then shows the authentication method that is currently active.